Capitec's internet banking rebuild, carried out by a single engineer with Claude Code, passed to a larger group after it reached staff pilot: six engineers hardened it for release in November 2026. The South African bank learned as much about people as about code. Group CIO Andrew Baker said, "The engineering challenge was easier than the human challenge," and added, "We weren't braced for the fact it was going to be successful."